**Quick summary, please: how does model coverage break down by platform for customer-facing EFS?**

Enterprise Frontier Safeguards (EFS) for customer traffic keeps your eligible customers' safety data in a bucket that you or they hold. It is in beta on the Messages API, and the platforms sort into three tiers:

- **Broadest:** Claude Platform on AWS, where support reads "All models".
- **Sixteen named models:** the Claude API and Claude Models on Google Cloud (Anthropic managed), with a list drawn from the Fable, Opus, Sonnet and Haiku families.
- **Three models:** Amazon Bedrock (bedrock-runtime) and Claude Models on Google Cloud (Google managed), limited to Claude Fable 5.2, Claude Fable 5.1 and Claude Fable 5.